**One piece of text, two readers**

Two steps in the Claude Cookbook's content moderation pipeline depend on the same wording. Matching a policy clause to the right field is one, and pulling that field's value out of an ad or listing is the other. In "Content policy enforcement with Claude", the compiler stage and the extractor stage both take this guidance from the descriptions attached to fields in the extraction schema. Those descriptions therefore deserve the detail one would give a careful human reviewer before a review.